**Should a Foundry proxy start reading `Authorization`?**

*I read that all Anthropic clients now use bearer tokens, so I'm about to change the proxy in front of our Foundry traffic. Right call?*

Leave that proxy's key handling alone. The move to `Authorization: Bearer` in the Anthropic SDKs for Claude API version `2026-10-21` excludes the Foundry clients, whose API key travels in `x-api-key`. That covers Python `AnthropicFoundry`, TypeScript `@anthropic-ai/foundry-sdk`, C# `AnthropicFoundryApiKeyCredentials`, Java `FoundryBackend`, PHP `Anthropic\Foundry\Client`, and Ruby `Anthropic::FoundryClient`. In Go, it holds for `APIKey` in `foundry.ClientConfig` and for a key supplied through `ANTHROPIC_FOUNDRY_API_KEY`. A proxy reading only `Authorization` would miss the key from these clients.